**Decision Guide: Matching a Need to a Claude Service Partner**

Listings on the Service partners page of the Claude marketplace state what each firm says it does. This guide pairs several needs with firms whose self-descriptions address them, and gives each firm's tier.

**If the work is trading software:** 28Stone Consulting (Select), founded in 2011, builds custom software for capital markets and financial services. Its work includes electronic and hybrid trading platforms and legacy system modernization.

**If a pilot has to reach production in a regulated industry:** Aivar Innovations Private Limited (Preferred) calls itself a co-build AI studio that takes enterprises beyond pilots to production. It builds governed agentic systems, enterprise AI and cloud-native platforms with built-in compliance for BFSI (banking, financial services and insurance), healthcare and other regulated industries.

**If the project involves Salesforce:** 10K Advisors (Select) is a Claude and Salesforce consultancy founded in 2016.

**If a European software developer is wanted:** Accedia (Select), founded in 2012, develops AI and custom software and cites clients in 20 countries on 5 continents.

**If the company is growing quickly:** 3Pillar Global (Select) offers technology consulting and full-lifecycle software development for high-growth companies.

**If AI should fit current workflows:** A.Team (Select) says its intelligence systems embed into existing workflows, learn from a client's decisions and get smarter with every business cycle.

**If audit, consulting, tax or advisory services are needed:** Deloitte (Global Premier) provides all four, and says its clients include nearly 90% of the Fortune 500 and more than 8,500 U.S.-based private companies.